**New to this. My `marketplace.json` isn't in the usual folder of my repo. Can Claude Code still find it?**

Yes, as long as you tell it where to look. A marketplace source is the object that says where Claude Code fetches a plugin marketplace's file. For the `github` and `git` types, the `path` field gives the marketplace file's location inside the repository. When you omit `path`, Claude Code uses the default, `.claude-plugin/marketplace.json`, so a repository with the standard layout needs no `path` at all. Set it only when the file lives elsewhere. Be careful not to mix this up with a `github` plugin source, the kind written on a plugin entry, which has no `path` field.